# Design note: reporting outcomes of Claude API Message Batch requests

**Goal.** Our batch report should show what happened to every request in a Message Batch, using only the data in each line of the results file.

**Three groups of outcome.** The `result` field on a line holds a Message output when processing succeeded, an error response when processing failed, or the reason that processing was not attempted. The report follows that split and has sections named Completed, Failed and Not attempted.

**Not attempted.** Results with `type` `"canceled"` or `"expired"` go here. Both consist of the `type` field alone, so the report prints the request's `custom_id` (the ID we assigned to it) and that one word. These rows get no error column, because the result carries no error object.

**Failed.** Results with `type` `"errored"` are counted by the `type` of their nested error object. The report reserves a row for each of the nine possible values:

- `invalid_request_error`
- `authentication_error`
- `billing_error`
- `permission_error`
- `not_found_error`
- `rate_limit_error`
- `timeout_error`
- `api_error`
- `overloaded_error`

**Naming.** Rows use the `type` string and not the object name, since the two can differ. A `GatewayTimeoutErrorObject` reports `timeout_error`, and its message defaults to "Request timeout". An `APIErrorObject` reports `api_error`, and its message defaults to "Internal server error". The report shows message text for readers but does not group on it, because the wording of a message can change.